**claude.ai connectors and `/schedule` need a claude.ai login**

claude.ai connectors and `/schedule` are examples of Claude Code features that depend on your claude.ai login. They aren't available while an Anthropic profile or Workload Identity Federation variables supply your credential. Switching takes three steps:

1. Stop using the profile or federation variables.
2. Restart Claude Code.
3. Run `/login` and select your claude.ai account.

When `/status` continues to show a `Profile` row, go through the steps again for the remaining profile or variables.